**Dated IDs and family aliases under `availableModelsMatch: "exact"`**

`availableModelsMatch` set to `"exact"` makes each model ID in Claude Code's `availableModels` allowlist permit only the version it names, and two kinds of entry deserve a closer look. An entry such as `"claude-opus-4-5"` also permits its dated Anthropic model ID, `claude-opus-4-5-20251101`. A family alias such as `"opus"` still permits the whole family unless another entry names a model in that family. The key is managed-only and requires Claude Code v2.1.283 or later.

```json
{
  "availableModels": ["claude-opus-4-5"],
  "availableModelsMatch": "exact"
}
```